# Annotated transcript: a research sub-agent's reminders on Claude Fable 5.2

Below is the message order from a sub-agent that a parent agent launched through the Claude API. Claude Fable 5.2 has preserved thinking, so each `thinking` block depends on the earlier conversation being replayed unchanged. The beta `mid-conversation-system-clear-at-2026-08-21` is enabled.

1. The user message gives the research task.
2. The assistant calls a lookup tool.
3. The user message returns the `tool_result`. **The cache breakpoint is set here**, because the next message cannot hold a `cache_control` marker.
4. The reminder follows immediately, with `text` content only, the sole kind it may carry:

```json
{"role": "system", "clear_at": "next_user_message", "content": "Cite the page for each figure you use."}
```

5. The assistant calls the tool again.
6. The user message contains `tool_result` blocks and nothing else. **Message 4 is cleared now.** A tool-results-only message qualifies as the next user message even though no person typed it.
7. The assistant writes its findings.

**Saving the run.** All seven messages are persisted, message 4 included, and all seven are replayed if the sub-agent resumes. The rule that mid-conversation `role: "system"` messages are stored and re-sent covers turn-scoped and plain ones alike, and sub-agent transcripts are not exempt.

**The same run without the beta.** Message 4 would not exist as a separate message. Its sentence would be a `text` block at the end of message 3, after the `tool_result` blocks. A later reminder would be added the same way to a later user message, with the old one left in place, since Claude Fable 5.2 acts on the newest.

**On Sonnet 5.5.** Neither form should be sent after every tool result.